# Configuration review: an AWS role for Claude Tag

An admin proposed this AWS role connection for Claude Tag's federated agent access, which lets Claude act in a Slack channel with the role's permissions.

```text
Allowed AWS hosts:  *.amazonaws.com
Planned work:       read files from the S3 bucket example-reports (us-west-2),
                    pull images from Amazon ECR,
                    install npm and pip packages from AWS CodeArtifact
```

**Comment 1: replace the wildcard.** `*.amazonaws.com` allows every host under that domain, even hosts the channel's environment doesn't allow. `*.googleapis.com` has the same effect on a Google Cloud connection. Find the connection in the **Cloud roles** table, check its **Allowed hosts** column, and change the entry in the **Edit connection** dialog.

**Comment 2: a regional host wouldn't fence in the account.** `s3.us-east-1.amazonaws.com` and hosts like it serve all AWS customers, so allowed hosts restrict services, not accounts. Claude can reach a resource in another AWS account if the role's permissions policy and that resource's policy both allow it. Name your own resources in the role's policy or add an `aws:ResourceOrgID` condition. For this bucket, you can also allow only `example-reports.s3.us-west-2.amazonaws.com`.

**Comment 3: two planned tasks won't work on covered hosts.** For any request a cloud connection covers, Agent Proxy swaps the `Authorization` header for the connection's credential and rewrites some paths (current behavior, may change). On hosts in this connection's **Allowed hosts**, Docker can't log in to an ECR registry, because an AWS signature replaces the registry password. Package managers such as npm and pip can't use CodeArtifact, because their CodeArtifact token is replaced the same way.